A privacy lawyer at an online marketplace has two items on her desk. A customer has written in asking for the personal data the company holds on him, and a supplier has sent its data processing terms for signature.

Both are covered by the `privacy-legal` plugin in Anthropic's Claude for Legal. DSAR Responder deals with data subject access requests, drafting the acknowledgment and the substantive response within statutory timelines:

```
/privacy-legal:dsar-response
```

DPA Reviewer checks a data processing agreement against the team's playbook, and it works from either side, as controller or as processor:

```
/privacy-legal:dpa-review
```

She reviews and verifies the drafts before anything is sent. Claude for Legal outputs are not legal advice, and the attorney using the plugin is responsible for the positions taken.